Months after launch, an engineer on a newsroom's research-assistant project tidies up configuration. The login provider is labelled `okta` in the agent server's settings, and she'd prefer something like `company-login`. Reporters have already created many agents and sessions.

She should leave it alone. On a self-hosted Claude Managed Agents server with single sign-on, each OpenID Connect identity provider has an issuer entry under `auth.issuers`, and its `name` field does two jobs:

```yaml
auth:
  issuers:
    - name: okta
```

First, `name` labels the issuer in the server's log lines. Second, the server records it as part of the creator of each resource. Because of that second job, the value must not change once people have created resources. The creator matters for access: a caller with the `developer` or `user` role sees and changes only what that caller created. Pick the `name` before the first people sign in and create resources.